**Q: I heard Opus 4.7 roughly caught up with Sonnet 4.6 on click precision. Can you confirm that?**

Yes, according to Anthropic's own testing. Its May 13, 2026 guide "Best practices for computer and browser use with Claude" reports that Claude Opus 4.7's clicking precision was roughly on par with that of Claude Sonnet 4.6, narrowing the gap seen between Sonnet 4.6 and Opus 4.6.

Anthropic points to a second advantage as well. Opus 4.7 has a higher resolution budget, up to 3.75 MP (megapixels) per image, which reduces how much a screenshot has to be downscaled in the first place. Anthropic calls Opus 4.7 a strong choice when you want Opus-level reasoning paired with strong click accuracy.